# The iOS Simulator pane is interactive

The iOS Simulator pane in Claude Code Desktop shows your app running in Apple's iOS Simulator next to the conversation, and it accepts input as well as displaying the device. Click and drag on the device screen to tap and swipe on a simulated iPhone or iPad, while Claude works or between tasks. Avoid tapping while the **Claude is using this device** badge is showing. The pane is in public beta on macOS for Pro, Max, Ultra, Team, and Enterprise plans, except Enterprise organizations with a HIPAA configuration enabled, and it isn't available with a third-party provider.